**For a follow-up question on the Anthropic API, I assumed I just send the new question and the server attaches it to the existing thread. What does the second request really need to contain?**

There is no stored thread to attach to, because the Anthropic API keeps no messages between requests. The follow-up request carries everything at once in the `messages` parameter: the original user question, Claude's reply as an assistant message, and the new user message. In Python, with `answer` holding the text of Claude's first reply, the list looks like this:

```python
messages = [
    {"role": "user", "content": "Define quantum computing in one sentence"},
    {"role": "assistant", "content": answer},
    {"role": "user", "content": "Write another sentence"},
]
```

Pass it as `messages=messages` to `client.messages.create`, and Claude receives all three turns together.